**New admin here. Most of our Claude Enterprise people have no individual cap. What governs their spend, and does a group limit get divided among the group?**

A member without a per-user override inherits a limit. It comes from their group if your organization uses group-based limits, from their seat tier, or from the organization-wide default. The Spend Limits API reports which one in the `source` field of the member's row from `GET /v1/organizations/spend_limits/effective`: `rbac_group`, `seat_tier` or `organization` respectively. Nothing gets divided. A group spend limit is a default applied to each member separately, so in a group of ten, all ten are gated against their own spend. There is no pooled group budget for them to draw down together.